One approval is what it takes to put a group of contacts into a sequence or campaign, onto a call list or into the CRM with the Common Room plugin for Claude, provided a workspace admin has allowed sequence enrollment, call lists and CRM export. Before approving, the user sees a count and a sample of the audience, which is assembled from named contacts, a segment, a filter or a signal, minus exclusions. Per-contact results and fixes for failures follow. The skill that does this is `contact-actions`.